`tar -tf` is the check to run on each archive of `/workspace` files copied from a self-hosted Claude Managed Agents session, on either Kubernetes or Docker Compose. Confirm that it lists the files that you expect. The contents were written by an agent, so treat them as untrusted. Unpack the archive in an empty directory, and don't run `git` in that directory. The rule also covers `git` being run indirectly through an editor or a shell prompt.